Ingrid, a marine ecologist, returns from three months of fieldwork and finds that the separate research app she used for data analysis with Claude is no longer running as a product. She wonders where her analyses should happen now and how to keep her earlier projects.

The app she remembers is the standalone Claude Science desktop app, and it has closed. Claude Science has moved into Claude itself, where a user turns it on instead of installing a separate program. Ingrid therefore continues in Claude with Claude Science switched on.

Because she used the old app, she can bring her earlier work along. She visits claude.ai/move-claude-science to add that work to Claude. A migration FAQ is also available for former users of the desktop app who have questions about the move.